# How to bring up a Zoom RTMS server with RTMSManager

Zoom Realtime Media Streams (RTMS) delivers meeting media, such as audio and transcripts, to a developer's server. These steps follow the RTMS quickstart in the Zoom plugin for Claude, a partner-built plugin in Anthropic's knowledge-work-plugins repository.

**1. Check the prerequisites.** You need Node.js 20.3.0 or later (24 LTS is recommended), a configured webhook endpoint, and a server that handles WebSocket connections. You also need a Zoom app: a General App for meetings and webinars, a Video SDK App for Video SDK, or an approved Contact Center / RTMS integration for Zoom Contact Center Voice.

**2. Write the `.env` file.** The client ID and secret come from App Credentials, and the webhook token is under Feature → Webhook.

```bash
ZOOM_CLIENT_ID=your_client_id
ZOOM_CLIENT_SECRET=your_client_secret
ZOOM_SECRET_TOKEN=your_webhook_token
```

**3. Fetch RTMSManager.** The quickstart recommends it over the alternative, the `@zoom/rtms` SDK. It ships in Zoom's official samples:

```bash
git clone https://github.com/zoom/rtms-samples.git
cd rtms-samples/boilerplate/working_js
npm install
```

**4. Initialize, forward events and start.**

```javascript
await RTMSManager.init({
  credentials: {
    meeting: {
      clientId: process.env.ZOOM_CLIENT_ID,
      clientSecret: process.env.ZOOM_CLIENT_SECRET,
      secretToken: process.env.ZOOM_SECRET_TOKEN,
    }
  },
  mediaTypes: RTMSManager.MEDIA.AUDIO | RTMSManager.MEDIA.TRANSCRIPT,
  logging: 'info'
});

app.post('/webhook', (req, res) => {
  res.status(200).send();  // FIRST!
  const { event, payload } = req.body;
  RTMSManager.handleEvent(event, payload);
});

await RTMSManager.start();
```

This route is shortened and omits the URL validation branch. Keep the order of its lines: the quickstart flags as critical that the handler sends HTTP 200 immediately, before it processes anything.